`Status` and `ID` can be read as soon as `client.Beta.Sessions.New` succeeds in the Go SDK, since both are fields of the returned Claude Managed Agents session. The call also returns an error value, which has to be checked first. Here `params` is an `anthropic.BetaSessionNewParams` value that references an existing agent and environment.

```go
session, err := client.Beta.Sessions.New(ctx, params)
if err != nil {
    panic(err)
}
fmt.Printf("Session ID: %s, status: %s\n", session.ID, session.Status)
```